Not every custom tool call that appears on a Claude Managed Agents (beta) event stream should be run on arrival. Some pause for confirmation, under `always_ask` or under `auto` with no determination. The TypeScript loop that follows dynamic workflow runs skips anything not already permitted by checking `evaluated_permission` on the `agent.custom_tool_use` event:

```typescript
switch (event.type) {
  case "agent.custom_tool_use": {
    if (event.evaluated_permission !== "allow") break;
    const result = await callTool(event.name, event.input); // you write callTool()
    break;
  }
}
```

Skipped calls marked `ask` stay unanswered with no time limit until another branch handles them. Writing that branch to allow every call is a mistake, since it cancels the confirmation step.